An e-commerce developer submits thousands of product descriptions as an overnight job on the Claude API. The organization has legacy zero data retention (Legacy ZDR), and since the submission went through without an error, she assumes that the job is covered.

Success does not show coverage. Under Legacy ZDR, a request using a feature marked "No" is not blocked unless Anthropic's feature eligibility table says otherwise. Such features are stateful by nature: the Batch API stores jobs, the Files API stores files, and code execution runs in persistent containers.

Using one of them places that specific data outside the Legacy ZDR arrangement, under the feature's documented retention policy. For her job at `/v1/messages/batches`, retention is 29 days. Sending the descriptions as standard `/v1/messages` calls would be ZDR eligible.